**Testing**, **In review**, **Not approved** and **Active** are the four statuses of a Linked billing app in the Claude Platform OAuth beta. **Testing** marks an app that you haven't published. **In review** means Anthropic is looking at the app or at a change to it. **Not approved** means Anthropic finished that review and didn't approve. **Active** means the app is live and any eligible customer can link to it. The Claude Console lists the status of each app on its OAuth apps page, at platform.claude.com/customers/oauth-apps.